**Does Claude's compaction automatically spare the most recent messages, or should I mark them somehow? I'm new to this.**

It spares nothing, and no parameter marks turns to keep. The Claude API summarizes every message included in a compaction request, the newest ones too. A turn keeps its exact wording only if it never enters that request.

This is the idea behind keep-tail compaction, a beta pattern that uses the header `compact-2026-09-04`. Suppose a conversation has ten turns and you want the last two intact. Submit turns one through eight for compaction and hold turns nine and ten back. When the summary block comes back, place it in front of turns nine and ten, and continue the conversation from that new history.